Notes that Claude saved in Monday's conversation are reachable in Friday's if two things are unchanged. Friday's request carries the identical tool entry, `{"type": "memory_20250818", "name": "memory"}`, in its `tools` list, and the application code that executes file operations reads from the store that received Monday's writes. This pairing of same entry and same store is how the client-side memory tool on the Claude API carries data across conversations for Claude 4 and later models.